Thirty transcripts from customer calls sit in a folder on Tomás's laptop. As a sales enablement lead, he has been asked what buyers keep bringing up, how often, and in what words. He started highlighting passages by hand and gave up at transcript six.

Claude Cowork handles this with /call-summary, a skill in the Sales plugin. It takes a folder of call transcripts and clusters them into themes, each with counts and quotes. The counts tell Tomás how frequently a topic appears, and the quotes give him the customers' own language for his report. He adds the Sales plugin, points Cowork at the folder holding the transcripts, and runs /call-summary. Where an admin manages plugins, the Sales plugin may not be available to him yet.